**The Zoom plugin's Whiteboard MCP tools reference and its schema warning**

The Whiteboard MCP tools reference in the Zoom plugin, a partner-built Claude plugin in Anthropic's knowledge-work-plugins repository, gives six of the eight Zoom Whiteboard MCP tools the same note: "Available on the Whiteboard MCP surface; validate request schema before use". These are the create and update tools. Only `list_whiteboards` and `get_a_whiteboard` lack the note, and those two are instead marked as covered by the guide's read workflow.